A logistics company has built its own screening service, and its IT team wants that service to look at documents that employees attach in claude.ai. Today the team can only review an upload after it has been saved, and it would like to stop an unwanted file at the door.

File checks for Inference hooks fit this goal. With file checks, the organization's AI security server makes an allow-or-deny decision on an upload before the file is stored. The feature entered beta on December 4, 2026, for Claude Enterprise organizations.

The team should plan around the scope. File checks cover some of the files that members upload on claude.ai, so the server should not be assumed to see every upload.